**Helm command for upgrading the self-hosted Claude Managed Agents server?**

*Kubernetes, database well beyond a few gigabytes. What do I run, and from where?*

Change to the top directory of the new release's extracted archive and upgrade the server chart. The standard command is:

```bash
helm upgrade cma-server kubernetes/server/chart --namespace cma-server -f cma-server-values.yaml --wait
```

A database bigger than a few gigabytes, like yours, calls for `--timeout 30m`. The new release migrates the database before the server starts, and the flag makes Helm wait for that migration:

```bash
helm upgrade cma-server kubernetes/server/chart --namespace cma-server -f cma-server-values.yaml --wait --timeout 30m
```

`cma-server-values.yaml` is your server values file, copied into that directory. When upgrading to 0.20.0, it needs `release: 0.20.0` at the top level, or `helm upgrade` fails. With autoscaling, this command doesn't start stopped servers, and separate steps apply.